A procurement agent in TypeScript compares supplier catalogs through dozens of tool calls, and its history should be summarized whenever it reaches 100,000 tokens. The old configuration said so with `compactionControl: { enabled: true, contextTokenThreshold: 100_000 }`, which the TypeScript SDK for Claude API version `2026-10-21` has removed.

Server-side compaction covers the same need by summarizing the conversation inside the API. The tool runner takes two options for it: the `compact-2026-01-12` beta, and a `compact_20260112` edit in `context_management`.

```typescript
const runner = client.beta.messages.toolRunner({
  // ...
  betas: ["compact-2026-01-12"],
  context_management: {
    edits: [{ type: "compact_20260112", trigger: { type: "input_tokens", value: 100_000 } }]
  }
});
```

The number that was `contextTokenThreshold` becomes the `value` of the `input_tokens` trigger. It must be at least 50,000 tokens, so a smaller old threshold has to be raised.